The `retrieve` method for Claude Tag Bundles takes a Bundle's ID and returns that one Bundle, a named set of access for Claude in Slack. In the Python SDK, the name is then available as `bundle.display_name`:

```python
client = anthropic.Anthropic()

bundle = client.beta.organization.claude_tag.bundles.retrieve(
    "capp_011CZkZjLP1cWxj5EtMmdgbq"
)

print(bundle.display_name)
```

The method belongs to the Claude Tag API, which is in beta and available to Claude Enterprise organizations only.